Dividing the work, juggling handoffs and stitching the results back together: according to Anthropic, these were the chores that used to fall on anyone managing multiple sessions across a build. That problem was the company's stated reason for redesigning Claude projects. The new version arrived as a beta in Claude Code and was announced on September 17, 2026, under the title "Projects redesigned: from folder to conversation."